**Putting another name on Claude invoices**

Sometimes the name attached to a card is not the name a subscriber wants printed on invoices for a web-purchased Claude Pro, Max, or Ultra plan. The setting for this appears during the process of adding a payment method or updating an existing one in Settings > Billing. Tick the box labeled "Use a different name on invoices".